**Q: I'm new to Claude and apparently my account got a limit reset. How do I actually use it?**

You use it from the usage page in your settings. A limit reset is an occasional offer for eligible Claude plans that restores usage, and it takes three steps:

1. Open Settings > Usage (claude.ai/settings/usage) in Claude on the web, Claude Desktop, or Claude Mobile.
2. Find the **Limit resets** section and click "Reset for free".
3. Click "Reset for free" a second time to confirm.

After you confirm, the reset can't be undone. The button isn't currently available in Claude Code in the terminal or IDE, so use one of the three apps above.